Anthropic's model recommendation for cascading ticket routing with Claude is Haiku, the fastest model. Cascading routing means that support intents are arranged in a tree and a ticket is handed from a classifier at one level to a classifier at the next. Because more than one classifier handles the ticket, latency can increase, and the Haiku recommendation accompanies that warning. In Anthropic's sample Python ticket classifier, the model ID passed to `client.messages.create` is `claude-haiku-5-5`.